**Delete Service Account Workspace Member with curl**

Delete Service Account Workspace Member can be called from a shell with curl to remove a service account from a workspace through the Claude API:

```bash
curl https://api.anthropic.com/v1/organizations/workspaces/$WORKSPACE_ID/service_accounts/$SERVICE_ACCOUNT_ID \
    -X DELETE \
    -H 'anthropic-version: 2026-10-21' \
    -H "Authorization: Bearer $ANTHROPIC_API_KEY"
```

Despite the variable name `ANTHROPIC_API_KEY`, the bearer value must be an OAuth access token with the `org:admin` scope. An Admin API key is not accepted.